**`code-architect`: purpose and focus**

`code-architect` is the Feature Development Plugin agent that designs feature architectures and implementation blueprints. Anthropic's README for the plugin gives it five focus areas: codebase pattern analysis, architecture decisions, component design, implementation roadmap, and data flow and build sequence. It is triggered automatically in Phase 4 (Architecture Design) of the `/feature-dev` workflow, and a user can invoke it manually for architecture design.